**Can I use the Spend Limits API to set one default cap for our whole org, or for a group? I assumed I'd just change the scope type in the POST body.**

That won't work. `POST /v1/organizations/spend_limits` accepts a single scope type, `scope.type: "user"`, so it can only write an override for an individual member of your Claude Enterprise organization. The broader defaults that members inherit, at the seat-tier, group, and organization levels, are configured in claude.ai settings.

A valid scope for the endpoint looks like this:

```json
{ "type": "user", "user_id": "user_01AbCdEfGh" }
```

In practice you set the shared defaults in claude.ai, then use this endpoint, with an Enterprise Admin API key holding `write:spend_limits`, for individual exceptions.